**Planning our roadmap. What's the earliest date Claude Sonnet 5.5 could be shut off?**

September 28, 2027 is the earliest possible date. The commitment is that Claude Sonnet 5.5 will be retired not sooner than that day, which falls one year after its release on September 28, 2026. Read it as a lower bound and not as a scheduled shutdown date.

The model's status is Active (legacy). It is still available, and requests to `claude-sonnet-5-5` on the Claude API can continue, but it is no longer the current Sonnet. That role belongs to Claude Sonnet 5.6, the model you should consider migrating to when you schedule the work.